Errors can be ranked in three ways, judging by the tool names in one Claude marketplace plugin: by sessions with errors (getTopErrorsBySessionsWithErrors), by impact on a goal (getTopErrorsByImpactOnGoal) and by missed opportunity (getTopErrorsByMissedOpportunity). Pages and page groups get their own pair, getTopPagesBySessionsWithErrors and getTopPageGroupsByLostConversions. All of these are tools of the Contentsquare plugin for Claude.